Halfway through writing a script to reissue an expiring certificate, a bike-share developer wonders whether the cluster already does this for the link between Claude and the dock-availability server.

It does when the Anthropic Helm chart for MCP tunnels on Claude Platform (research preview) is installed with programmatic access, the mode that uses Workload Identity Federation. The chart deploys a CronJob named after the Helm `fullname` plus the suffix `-cert-renew`. Each day it runs `setup renew-cert`. Two values control it:

- `serverCert.cronSchedule` sets when the job runs, by default `0 0 * * *` UTC.
- `serverCert.renewBefore` sets how close to expiry the server certificate must be, by default 30 days. Outside that window the job does nothing.

The developer's effort is better spent on alerts, since monitoring expiry and confirming that renewal completes remain the operator's responsibility. Installs without programmatic access have no such CronJob.